**Q: A colleague told me that `thinking` is on the list of things Threads don't support in the Claude Messages API. Is that true?**

Yes, `"thinking"` is on that list. The Messages API type `ThreadUnsupportedFeatureName` names the request fields and organization settings that Threads do not support, and it has six values:

- `"cache_control"`
- `"context_management"`
- `"fallbacks"`
- `"hipaa"`
- `"inference_hooks"`
- `"thinking"`

These strings appear as entries of the `unsupported` array in `ThreadUnsupportedRequestErrorDetails`, the error-detail object whose `error_code` is `"thread_unsupported_request"`. Since an entry can refer to an organization setting as well as a request field, not every value has to correspond to something in the request body.